Files are back from backup on both machines that serve a hotel group's housekeeping assistant, yet the developer suspects that the certificate among them is out of date.

The suspicion is reasonable. After you restore `data/` for a Claude Enterprise MCP tunnel on Docker Compose, the server certificate can be expired. Go down this list for each host and take the first case that matches:

1. **Your own server certificate:** copy in the current one with the copy command from certificate setup.
2. **An added host:** copy the certificate from the first host.
3. **The first host:** run the renewal command from the deployment directory.

```bash
docker compose run --rm -T setup renew-cert --output=dir:/data --renew-before=720h
```

The hotel group doesn't supply its own server certificate, so its first host renews and its added host copies. Both containers are then created again. Research preview tunnels need release 3.0.0 or later.